The three-step decision frame in Claude Academy's Claude Enterprise deployment course appears in every lesson that sets a configuration decision, always in the same order. "Your decision" states what is being decided. "The choices you can make" lays out the options and what points toward one over another. "If you change this later" covers what to consider, for the admin and for members, before reversing the decision.